Before recommending any tool to his team, an IT lead at a logistics firm wants an inventory of its parts. His admins have asked for a Salesforce add-on for Claude, and he needs to know what comes in the package.

For Cirra AI Salesforce Admin, a plugin in the Claude marketplace, the listing answers this under "What's included". It shows six skills by name: sf-apex for Apex code, sf-audit for org audits, sf-cms for Salesforce CMS content, sf-data for data and SOQL queries, sf-diagram for architecture diagrams, and sf-experience-cloud for Experience Cloud sites.

The listing also shows a PreToolUse hook, described as something that "Runs before a tool call". A Cirra AI connector to mcp.cirra.ai completes the inventory, since the plugin is made for use with the Cirra AI MCP Server.